Suppose version 2 of an agent has a mistake in its system prompt. Claude Managed Agents offers no way to alter version 2 itself. Sending a corrected prompt to `POST /v1/agents/{id}` produces a newer version, while version 2 keeps its original contents. This follows from how Managed Agents stores agent configurations: versions are immutable, and the agent's history is append-only, so it only grows.